**The wait tool is basically API plumbing, right? It shouldn't count as one of my tools.**

**Answer:** It does count. For async tools on the Claude Messages API, you declare the wait tool in `tools`, Claude calls it when it has nothing else to do or say until a result arrives, and your application answers the call. Three things follow from its being a regular entry:

- Adding it changes `tools`, which invalidates the prompt cache. Declare it on the first request.
- Token counting includes it.
- Forced tool use covers it: `tool_choice` of `any` can select the wait tool, and `tool_choice` of `tool` can name it. That holds only where the model and the thinking setting permit forced tool use.